Checkout threw server errors on April 22, and Lena, the developer who led the response, now has to write it up. Her first attempt was typing "write up the outage" into Claude Cowork, and she suspects a more specific request would serve her better.

A fuller prompt names the channel and every deliverable. With Slack connected and a working folder holding her team's template, she can copy this into Claude Cowork:

```
From #inc-2026-04-22-checkout-5xx, reconstruct the sequence of events with timestamps, write the customer impact summary, identify the root cause and contributing factors, and draft the postmortem in our template with owners on every action item. Be blameless: describe what the system did, not who made a mistake.
```

The prompt works with or without the Engineering plugin. For a different incident, she swaps in that incident's channel name.